**Q: Which benefits were companies least counting on from their AI agents?**

Four outcomes sat at the bottom of the list in the 2026 State of AI Agents Report on claude.com, which asked what measurable outcomes organizations expected from AI agents over the next 12 months. Revenue growth or new revenue streams was named by 29% of respondents. Faster time-to-market for products or services drew 27%, and stronger compliance or risk management drew 23%. Creation of new products, services or business models was the least expected, at 19%. For comparison, the top answer, increased efficiency or faster task completion, was chosen by 44%.